Organizations other than Claude Enterprise organizations can't manage a Claude Tag Bundle's host allow and block rules by API. Those rules, called domain entries, are handled by an interface that is restricted to Claude Enterprise and is still in beta: the Claude Tag API. The header that identifies this beta is `experimental-claude-tag-2026-10-21`.